Searching an error string for `organization_not_eligible` worked in the Go version of a tide forecasting company's setup tool. The same search in the new Rust version never matches, even when the request is refused for that reason.

The tool registers a bucket through the Admin API for customer-owned storage in Enterprise Frontier Safeguards (EFS, in beta). A refused request carries its reason in `error.details.error_code`, and the SDKs expose it differently. In Go, Java, PHP and Ruby, among others, the error's text holds the entire response body, so the code can be found there. The Anthropic Rust SDK's error text doesn't include the body.

In Rust, the developer calls `error_code()` on the API error and works with what it returns. A code of `organization_not_eligible` means that customer-owned storage isn't available to the organization.